**`usage.list_cost` on a session thread**

On a Managed Agents session thread in the Claude API (beta), `usage.list_cost` is the thread's cumulative cost across all turns, priced at public list rates. It is absent until cost tracking is available for the thread. Per-thread figures do not sum exactly to the session's own `usage.list_cost`, for two reasons: each figure is rounded to the nearest cent independently, and the session aggregate additionally includes session runtime. The session figure is authoritative, and a budget is enforced against it.